Marisol teaches first-year composition at a community college. Her students already use chatbots, and she has been improvising a ten-minute talk about working with them sensibly. She has no way to tell whether anyone learned anything, and her department chair now wants a plan that other instructors can follow.

Teaching AI Fluency, a course on Claude Academy, fits her need. It equips academic faculty and instructional designers to teach and assess AI fluency in instructor-led settings, which describes her classroom. The course builds on the 4D AI Fluency Framework and adds strategies in three areas: assessment, assignment design, and discipline-specific application. Those areas cover measuring what students learned, designing the work they do, and adapting the framework to writing instruction. Marisol can find the course at https://academy.claude.com/courses/teaching-ai-fluency.